**Cost control for dynamic workflows**

Claude Code dynamic workflows, scripts that coordinate many subagents, are kept affordable through the prompt and through monitoring. Be explicit in the prompt about structure, including how much verification runs and which stages could use a cheaper model, and watch the cost of each run. Workflows that verify everything cost more than workflows that verify nothing. The same structure scales to hundreds of items, but the token budget is the constraint.